Two weeks after relocating her architecture firm's plugin catalog to a new repository, Hannah is tidying the configuration. One setting looks like scaffolding left over from the migration, and she is tempted to delete it. Meanwhile, three colleagues are on long leave, and their laptops have been closed since before the change.

The setting is `expectedName`, and in Claude Desktop on 3P it should stay. When an administrator moves a plugin marketplace (a `marketplace.json` catalog of Claude plugins) to a new source, the new entry in `allowedPluginMarketplaces` carries `expectedName` set to the marketplace's `name`, in the same letter case. Without `expectedName`, a device that hasn't yet loaded the new source removes the old marketplace and uninstalls its plugins. The three closed laptops are in exactly that state. Hannah leaves `expectedName` on the entry, so those devices can keep their plugins when they come back.